**Q: My understanding is that the morning report in Claude for Manufacturing can run overnight with nobody there to approve anything. Is that correct?**

That's correct. Morning plant pulse is the scheduled chain that runs `data-consolidate` and then `daily-production-report`. Of the plugin's five chains of skills, it is the only one with no approval gates anywhere in it.

The plugin's README explains why it is safe to run unattended overnight: the chain writes to no system of record. Its dashboard, the Operations Command Center, lives in the user's own Claude artifact store. This doesn't extend to the other four chains, which do have gates. RFQ to quote, for example, has four of them.